**This is my first Zoom integration. After I approve the app, Zoom sends me back to my callback page without any error, but my Team Chat app acts like it has no token. Where did it go?**

A successful callback does not by itself mean the app holds a token. The Team Chat OAuth troubleshooting guide in the partner-built Zoom plugin, found in Anthropic's knowledge-work-plugins repository, gives three things to verify. First, check that your callback route actually exchanges the `code` on the server side. Second, check that the `state` value is validated and has not expired. Third, check that the token is persisted, meaning saved, in the place your UI expects to find it: a session, a database, or local storage for a demo.